Moving forward or backward through an organization's invites in the Claude API is done by naming an object's ID as a reference point. To fetch the page that comes directly after a given invite, send its ID in the `after_id` query parameter. To fetch the page that comes directly before it, send the ID in `before_id` instead. This cursor-based pagination applies to `GET /v1/organizations/invites`, the List Invites endpoint of the beta organization API.